**Removing a declined query from the history**

When Claude declines a request, a client that kept the request in its history would send it again along with the next follow-up. The Model Context Protocol (MCP) tutorial client, docs version 2026-07-28, prevents that by deleting the query from the conversation and telling the user what happened. In TypeScript the notice reads `[The model declined to answer; the query is not kept in history]`. The trigger for this handling is an Anthropic Messages API response whose `stop_reason` equals `refusal`.